**Is 1000 the page size cap everywhere in the Compliance API?**

One Claude Compliance API list call told me `limit: Input should be less than or equal to 1000`. Can I hardcode `limit=1000` for all my list calls?

**Answer:** Don't. Each Compliance API list endpoint has its own allowed range for `limit`, so no single constant is known to suit them all. The number in that message is the maximum for the endpoint you called and says nothing about the others. Going above an endpoint's maximum gives you a 400 `invalid_request_error` rather than a page of results. Look up the `limit` constraint on the reference page for each endpoint, store the value per endpoint, and resend the failed request with a number inside the range.